An R&D director needs to tell her board which level of access the company's protein design work is likely to require. The Binder Gauntlet guide, in Anthropic's anthropics/life-sciences repository, gives an expectation along with a caution.

The guide expects its binder design use case to fall under the program's **Standard Use** grant. It cites the program's launch post, which names basic science and R&D among the areas that Standard Use is designed for, and it notes that "Drug and countermeasure discovery and preclinical support" is a published category.

The guide does not settle the matter for her company. Whether the work is in scope is decided by the use case that her organisation declared and had approved. If she is unsure which category to file under, the guide says to ask the organisation's program contact.